**Trailing wildcards in Claude Code's `cmd` deletion check**

A trailing wildcard in the target of `rd`, `rmdir`, `del` or `erase` counts as the folder it empties when Claude runs the command through `cmd` from the PowerShell tool. Claude Code (v2.1.283 or later, check on by default) then asks whether that folder is a system path, such as a drive root or your home directory.

```powershell
cmd /c del /q C:\*      # denied: counts as C:\
cmd /c del /q dist\*    # in your project: not denied by this check
```

`Remove-Item` differs, because any target ending in `\*` or `/*` is denied for it.